A Java platform maintainer is upgrading many projects at once and sees two traps: a namespace change that touches everyone, and a library that other teams also use. The code-modernization plugin's modernize-brief command has an override to its usual leaf-first uplift order for each.

A dependency delta that every consumer shares, such as an ORM major version or `javax` to `jakarta`, forces a coordinated cut. It gets its own cross-cutting phase, not an incremental leaf-first one.

A shared node with consumers outside the scope, as found by the preflight boundary check, needs an explicit decision in the phase that touches it. The options are:

- Keep it buildable for old and new consumers, by multi-targeting or publishing both.
- Widen the scope to include the consumers.
- Schedule the break.

The node is never silently migrated in place.